# Questions and answers: overriding Claude Code's default behavior

**I disabled the auto-updater. Can my plugins still update automatically?**
Yes. Set the environment variable `FORCE_AUTOUPDATE_PLUGINS` to `1`, and Claude Code auto-updates plugins even while `DISABLE_AUTOUPDATER` has the main auto-updater switched off.

**My terminal handles clickable links, so why are most links in Claude Code plain text?**
Without `FORCE_HYPERLINK`, Claude Code enables most hyperlinks only after detecting terminal support, and your terminal may not be auto-detected. `FORCE_HYPERLINK=1` enables clickable OSC 8 hyperlinks in that case. The PR or merge request badge in the footer and long sign-in URLs don't depend on detection, so they are links with the variable unset as well.

**How do I get a 5-minute prompt cache when other configuration asks for an hour?**
Set `FORCE_PROMPT_CACHING_5M=1`. The TTL (time to live) is then 5 minutes even where the 1-hour TTL would otherwise apply. Three variables yield to it: `CLAUDE_CODE_PROMPT_CACHE_TTL`, `CLAUDE_CODE_SUBAGENT_PROMPT_CACHE_TTL`, and `ENABLE_PROMPT_CACHING_1H`. Two settings do too: `promptCacheTtl` and `subagentPromptCacheTtl`.

**Can I keep my account details off screen while presenting?**
Demo mode does this. `IS_DEMO=1` hides your email and organization name in both the header and `/status` output, and onboarding is skipped. It is useful when streaming or recording a session.

**Where do these variables go?**
Set them in the shell for one terminal session, or under `env` in a settings file to apply them on every run:

```json
{
  "env": {
    "FORCE_AUTOUPDATE_PLUGINS": "1",
    "FORCE_HYPERLINK": "1",
    "FORCE_PROMPT_CACHING_5M": "1"
  }
}
```